Anthropic's data retention exemption applies to Covered Models, the Claude models that require data retention. An organization that already has Legacy zero data retention (Legacy ZDR) can request it through the Enterprise Frontier Safeguards (EFS, beta) application and then use supported Covered Models under Legacy ZDR. Three limits apply. The exemption doesn't turn Legacy ZDR on. It covers only organizations that are for internal use and have HIPAA readiness turned off. When it comes from the EFS application, Cyber Verification Program requests fall outside it.